A staffing agency's onboarding tool creates labels for Claude projects seconds after recruiters open them. Some of those calls come back as not found, so a developer proposes looping on every such failure until it clears. A colleague assumes that the SDK already does this.

Both ideas are wrong for project tags, a beta feature of the Admin API. A project created moments ago can return a `404` error for a short time, and this is the one `404` for a project that deserves another attempt. The SDK doesn't retry it, so the tool's own code has to send the request again. Any other `404` error for a project shouldn't be retried. It means that the API can't find the project, and the step to take is checking the ID. The retry logic should therefore apply only to projects that the tool knows are brand new.